# Worked Example: From a Clinical Description to a Validated ICD-10 Code

Suppose a payer's reviewer using the Prior Authorization Review Skill from Anthropic's anthropics/healthcare repository has a request that mentions diabetes in words but gives no complete diagnosis code. The ICD-10 MCP connector has six tools, and this case can draw on all of them.

The reviewer begins with `icd10_search_codes`, the connector's primary entry point. It searches diagnosis codes by clinical description, symptom, condition or partial code, so the wording in the request is enough to produce candidates.

If the candidates are hard to place, two browsing tools give context. `icd10_chapters` lists all 21 ICD-10-CM chapters with their code ranges and is a good starting point for orientation. `icd10_category` browses by chapter, body system or condition type, and "diabetes" and "circulatory" are both examples of what it accepts.

One candidate may turn out too broad or too narrow. The third browsing tool, `icd10_hierarchy`, moves along parent-child relationships in the code tree, downward to more specific codes or upward to broader ones.

With a likely code in hand, the reviewer calls `icd10_get_details` and reads its description, its billability, its chapter placement and the coding guidance attached to it.

The last call is `icd10_validate`, which checks one or more codes for correctness and billability. That tool is meant for pre-submission claim validation, and several codes from the same request can be checked together.